**Finding broken formulas with the Excel demo agent's recalculation script**

*So I'm playing with the Excel agent from anthropics/claude-agent-sdk-demos, and I'd love a way to learn whether a spreadsheet has broken references or divide-by-zero cells without clicking through it. Does anything in the demo report that, ideally in a form I can parse?*

The xlsx skill's `recalc.py` script does this. Given a file, it recalculates all the formulas using LibreOffice, checks for errors such as #REF! and #DIV/0!, and returns JSON with the error details. Run it from the `excel-demo/agent` folder with the virtual environment active, where the timeout in seconds is optional:

```bash
source .venv/bin/activate
python .claude/skills/xlsx/recalc.py <excel_file> [timeout_seconds]
```